**Q: We removed `bash` from an agent in Claude Managed Agents, but our deployment and our lead agent seem to use the old config. Why?**

Both are pinned to a version of the agent. In Claude Managed Agents (beta), a deployment pins one agent version, and updating the agent does not move that pin. Point each deployment at the new version yourself.

The same holds between agents. When another agent names the updated one in the `predefined_agents` list of its `subagents` or of its `workflows`, it continues to use the version it pinned, so that referencing agent needs an update too. The list is spelled `predefinedAgents` in Java and PHP and `PredefinedAgents` in C# and Go. After any agent update, check deployments, the agents that list this agent, and existing sessions, since the update reaches only new sessions.